**What C# LSP enables for .cs files**

C# LSP, a Claude Code plugin from the Claude plugin marketplace, enables five capabilities for `.cs` files: intelligent code completion, real-time diagnostics, symbol navigation, hover documentation and refactoring. These come through its integration of a C# language server, the Roslyn-based csharp-ls, into Claude Code. The listing ties all five capabilities to C# source files with the `.cs` extension.